An engineer wants a federated job to manage organization invites through the Claude Platform Admin API and targets a service account whose role is `admin`. That role alone is not enough. If the Workload Identity Federation rule still carries `workspace:developer`, the job's token reaches only the Claude API in that rule's workspace. The scope has to match the goal too. With the `admin` account in place, setting the rule's `oauth_scope` to `org:admin` yields full Admin API access, with a few requests excepted.